**Q: Why would the litigation-legal deposition-prep skill care where I'm planning to send the output?**

Sending privileged work to the wrong place waives the protection. The deposition-prep skill in Anthropic's litigation-legal plugin therefore tells Claude to run a destination check before producing output. If you have named a destination, such as a channel, a distribution list, a counterparty or "everyone", Claude is directed to ask whether it sits inside the privilege circle, the group that can receive the material without the protection being lost. The skill lists destinations that waive the protection: public channels, company-wide lists, the counterparty or opposing counsel, vendors, and, for work product, clients.